# How to export spend by tag in Claude Enterprise

Eligible Claude Enterprise organizations can label projects, chats and sessions with tags. A tag is a reporting category such as `cost_code`, and a value is the code itself, such as `CC-1042`. Primary Owners, Owners, and custom roles with Analytics view and Billing view access can view the resulting spend.

1. Go to Organization settings > Spend > Usage > Spend by tag.
2. Select your tag in the "Group by" menu. Every value is split between projects on one side and chats and sessions on the other.
3. Narrow the results with the "Period" and "Product" menus.
4. Click "Export CSV" to download them.

The data ends at the close of yesterday in UTC, so today's work is never included.

**Labels you will meet**

- "No tag" collects spend that has no value when you group by a tag.
- "Not in a project" collects spend outside any project when you group by project.
- "Private project" replaces the name of a private project, both on screen and in the CSV. For classic projects, the real names still appear in the Analytics dashboard, the Analytics API and the Compliance API. A project on the new version of projects (beta) carries this label unless the whole organization can open it.

**Before trusting a date range**

A project is listed only once it has been used within the dates you picked. Reporting begins when project tags became available to your organization, so earlier dates are not a complete history. Spend also counts toward a tag only from the moment the tag was added, and changing a tag leaves past usage under the tag the project had then. The newest usage may sit under the previous tag or under none, which is usually corrected within a few days.